A product analyst schedules a weekly cloud job in Claude Code and wants to choose how hard the model works on it. He also maintains a long shell script that prepares the cloud environment, and he keeps losing his place in a plain text box.

Claude Code 2.1.312 added two things for cloud sessions that cover both needs. When he creates or edits a routine that runs in the cloud, the model picker now includes an effort level, so he sets effort alongside the model. In cloud environment settings, the setup script box gained a Bash editor with colors, line numbers and a Copy button, so he can read the script by line and copy it out.